**I made a brand-new Google Cloud project for our Claude storage bucket, and the apply died when a grant was refused. Bad permissions on my side?**

It may only be timing. The Terraform file for customer-owned storage in Enterprise Frontier Safeguards (beta) creates your Google Cloud Storage bucket, key, and grants, and the fix depends on what Google Cloud refused:

- **A grant or the bucket, in a new project:** wait 10 minutes.
- **A grant to an Anthropic account or to Cloud Storage:** allow the accounts.
- **The key or the bucket, refused by an organization policy:** check your other policies.

After the matching fix, apply again. Some failures have fixes of their own, such as a tainted grant, a taken bucket name, or "Instance cannot be destroyed." When a failure has no listed fix, rerun the apply from the same folder with the same values.